**How does the Claude Cookbook RAG guide decide whether a generated answer is right? String matching against a reference?**

No, a judge model decides. The end-to-end evaluation in the Claude Cookbook's retrieval augmented generation (RAG) guide, published July 2, 2024, has a model compare each Generated Answer (the RAG system's reply) with a Correct Answer (the reference). In the recorded run the judge was Claude 3.5 Sonnet, grading answers generated by Claude 3 Haiku. The judge returns XML in this shape:

```xml
<content>
<explanation>...</explanation>
<is_correct>true</is_correct>
</content>
```

The `<explanation>` element holds the judge's reasoning in prose, such as which key points the answer covered or missed. The `<is_correct>` element holds the verdict, either `true` or `false`. Both sit inside the outer `<content>` element.